**System Libraries and Major Component (GPLv3)**

"System Libraries" is a term in the GNU General Public License v3.0, reproduced for FFmpeg 7.0.2 in THIRD_PARTY_NOTICES.md of anthropics/skills. For an executable work it means anything, other than the work as a whole, that is included in the normal packaging of a Major Component without being part of it, and that serves only to enable use of the work with that component or to implement a Standard Interface with a publicly available source implementation. A "Major Component" is a major essential component (kernel, window system and so on) of the operating system the work runs on, a compiler used to produce it, or an object code interpreter used to run it.